**Why published MCP server data might be reset, and where to report problems**

Data resets and breaking changes are both possible for people who publish Model Context Protocol (MCP) servers before the registry becomes generally available. The reason is the service's current stage: the MCP Registry is a preview. Problems found during this period go to the issue tracker of the `modelcontextprotocol/registry` repository on GitHub, located at github.com/modelcontextprotocol/registry/issues.